Marta edits a travel blog with two freelance writers. She wants help getting her guides into AI-generated answers, but her writers own the words, and she does not want a tool that rewrites posts or pushes changes live.

Atlan's "AEO Skills: AI Visibility Audit and Reports" plugin for Claude fits that boundary. Its listing describes it as meant for answer engine optimization (AEO), generative engine optimization (GEO) and AI SEO, and it states plainly: "It reports and advises: it does not write or publish content." So Marta gets findings and recommendations about her own site, and the writing and publishing stay with her and her team. If she had wanted something to draft new guides or post them, this plugin would not do that job.